**How do I watch what a Claude Managed Agents session is doing from Python, and which events should I handle?**

Open the session's event stream in a `with` block and branch on `event.type`. `BETAS` below is the beta list you pass on Managed Agents calls.

```python
import json

pending_tool_calls = {}
with client.beta.sessions.events.stream(session.id, betas=BETAS) as events:
    for event in events:
        if event.type == "agent.custom_tool_use":
            pending_tool_calls[event.id] = event
        elif event.type == "agent.tool_use":
            print(event.name, json.dumps(event.input))
        elif event.type == "agent.message":
            print("".join(b.text for b in event.content if b.type == "text"))
        elif event.type == "session.status_idle":
            break
```

`agent.custom_tool_use` is a call to a tool you defined, with `id`, `name` and `input`. `agent.tool_use` reports a tool such as bash, with `name` and `input`. `agent.message` holds content blocks with text. `session.status_idle` carries a `stop_reason`, which you should check to see whether the agent is waiting on a custom tool.